**Q: I saw that Claude subagents cut costs by a third. Can I put that figure in the forecast for our everyday, routine requests?**

Not without measuring. The one-third figure comes from work larger than one context window. There, an orchestrator (a Claude model that hands parts of the job to subagents) using subagents on the next model down cost about a third less than the orchestrator's model alone at its default effort. On Anthropic's defect-search benchmark, the pairing was Claude Opus 5.5 with Claude Sonnet 5.5 subagents. Quality showed no measurable loss on that work, and up to 25 subagents ran at a time. Routine work is a separate case with no such figure attached, so run your own tasks both ways and compare accuracy as well as cost before forecasting anything.